**Q: How big is the Zoom Commerce API? I'd like a rough sense of the surface before I start building.**

According to the Commerce reference in the partner-built Zoom plugin (anthropics/knowledge-work-plugins on GitHub), the Zoom Commerce API has 33 endpoint operations across 31 path templates, grouped under 8 tags. The operation count for each tag is:

- Account Management: 4
- Billing: 3
- Deal Registration: 5
- Order: 4
- Platform: 3
- Product Catalog: 3
- Quote: 6
- Subscription: 5

Quote is the largest group. There are more operations than path templates because some paths accept two methods. For instance, `/commerce/quotes/{quoteReferenceId}` and `/commerce/deal_registrations/{dealRegKey}` each support both GET and PATCH.